An entry in the `$rules` list of TRES Finance's `createSubTransactionRollupRules` mutation describes one rollup rule, which aggregates repetitive sub-transactions per interval. All keys are camelCase. The top level holds `name`, `interval` and `createdBy`, and a nested `rule` object holds fields such as `internalAccountId` (an integer identifying the wallet), `assetId`, `platform`, `balanceFactor`, `fees` and `methodIds`. The tres-rollup-rules skill of the TRES Finance plugin for Claude Code gives this example:

```json
{
  "name": "ETH outflow gas — wallet-1 (daily)",
  "interval": "DAY",
  "createdBy": "AI",
  "rule": {
    "internalAccountId": 123,
    "assetId": "ethereum_native",
    "platform": "ETHEREUM",
    "balanceFactor": "OUTFLOW",
    "fees": "ONLY",
    "methodIds": ["0x573ade81"]
  }
}
```